**Exported my admin key, but the Compliance API cURL sample ignores it**

*I set `ANTHROPIC_ADMIN_KEY` and pasted the Activity Feed example unchanged. Why isn't my key being used?*

The Claude Compliance API cURL examples read `$ANTHROPIC_COMPLIANCE_ACCESS_KEY`, which is the variable for a Compliance Access Key. Each key type has its own variable so that one doesn't overwrite the other when you provision both:

```bash
export ANTHROPIC_COMPLIANCE_ACCESS_KEY=sk-ant-api01-...
export ANTHROPIC_ADMIN_KEY=sk-ant-admin01-...
```

To call the Activity Feed with a Console Admin API key, edit the example and put `$ANTHROPIC_ADMIN_KEY` where `$ANTHROPIC_COMPLIANCE_ACCESS_KEY` appears. The admin key must have been created while the Compliance API was on for your organization, or it won't reach the feed.